**How an RTMS bot signs its signaling handshake**

To sign its handshake on the signaling WebSocket, the bot in the Zoom plugin's Real-Time Media Streams (RTMS) example, kept in anthropics/knowledge-work-plugins, needs three inputs: the current time from `Date.now()`, the `sessionKey`, and `WEBHOOK_SECRET_TOKEN`. The first two are joined with a colon, timestamp first, giving the message `${timestamp}:${sessionKey}`. The third serves as the key. The expression `crypto.createHmac('sha256', WEBHOOK_SECRET_TOKEN).update(message).digest('hex')` then yields an HMAC-SHA256 value in hexadecimal, which the code stores as `signature`.